# Questions about a session's event history in Claude Managed Agents

Claude Managed Agents (beta, header `managed-agents-2026-04-01`) communicates through events: you send some to direct the agent, and the session emits others to report its state and progress. The answers below use the Python SDK, where `client` is the SDK client and `session` is an existing session.

**I opened my stream late. Can I still see what happened earlier?**

Yes, but not through the stream, which delivers only the events emitted after it opens. Ask for the history instead. `client.beta.sessions.events.list(session.id)` retrieves the session's full event history.

**Where are the events in the response?**

They are in the `data` attribute. Each event has fields such as `type` and `processed_at`:

```python
events = client.beta.sessions.events.list(session.id)
for event in events.data:
    print(f"[{event.type}] {event.processed_at}")
```

**Do I have to fetch everything and discard the events I don't want?**

No. The list call takes a filter of event type strings and returns only events of those types. This call narrows the history to tool calls and their results:

```python
events = client.beta.sessions.events.list(
    session.id,
    types=["agent.tool_use", "agent.tool_result"],
)
```

**A colleague works in Go. Is the filter called the same thing there?**

The spelling changes with the interface. Python uses `types`, while Go and C# capitalize it as `Types`. A curl request names it `types[]`, and the CLI flag is the singular `--type`.

**Can I filter with the names from my webhook handler?**

Check them first. Webhook event types are a separate set, and some names differ from the session's event types: webhooks use `session.status_idled` where the stream uses `session.status_idle`.